**Q: My eval already has a model checking whether Claude's answers make sense. Claude is generating code for me, so isn't that check enough?**

No, not when the output is code. A response can read as sensible and still fail to parse, or arrive wrapped in explanation when you wanted only code. The Claude Academy course "Claude with Google Cloud's Vertex AI" teaches code-based grading for exactly this situation. When you evaluate an AI model that generates code, you add a grader written in ordinary code that verifies two more things: that the generated code has valid syntax, and that it follows the correct format. The judgment about whether the answer makes sense stays in your evaluation, and the code grader works alongside it.